Hana, a tenant administrator at a regional transit authority, is writing a support request asking Anthropic to switch on automatic account syncing from her agency's directory. She can delete the draft. In Claude for Government, this syncing is SCIM provisioning, and it is configured entirely from the tenant's Identity and access page. Anthropic doesn't need to do anything.

One prerequisite applies: the tenant needs at least one verified domain before a SCIM token, the bearer token that the identity provider authenticates with, can be generated. Domains that Anthropic registered during onboarding are already verified. If Hana has none, she enters one in **Claim a domain**, clicks **Claim**, publishes the DNS TXT record shown, and clicks **Verify now**. She should verify the domain of her own email address first, or she can lose access.